Curious by habit, a librarian who uses Claude to look up Anthropic's free courses wonders what the learning site finds out about him with each question.

The Claude Academy connector is anonymous. It involves no account, sign-in, or token, it doesn't know who he is, and it doesn't see the conversation. For a tool call it receives only the search words or page path that Claude sends, and it returns public Academy content.

Server logs record the tool called, the filter values used, the Academy page read, the number of results or an error code, and the name and version reported by the Model Context Protocol (MCP) client. They never hold the search text or his identity. Where search ranks by meaning, one of Anthropic's service providers also processes the search words.